**Textbook passage: the position of a progress update around a Claude tool call**

On models that support the beta progress updates feature of the Claude API, such as Claude Fable 5.2 and Claude Opus 5.5, up to three blocks gather around one tool call. A reasoning `thinking` block comes first when there is one. The progress update, a short note on the work in hand, follows as a distinct `thinking` block bearing its own signature. Last is the `tool_use` or `server_tool_use` block that the update introduces.

The middle position is optional. No tool call has more than 1 update ahead of it, and Claude is free to omit any of them. An update that does arrive may be empty under every `display` value, and an interface should display nothing for such a block.

Interleaved thinking is a separate matter. Updates appear with it and without it, and one response may contain both.

Streaming keeps the same order. The update block opens with blank fields:

```json
{"type":"content_block_start","index":1,"content_block":{"type":"thinking","thinking":"","signature":""}}
```

Text then arrives in `thinking_delta` events:

```json
{"type":"content_block_delta","index":1,"delta":{"type":"thinking_delta","thinking":"Tokens in auth.py last an hour. Checking whether session.py refreshes them."}}
```

A `signature_delta` follows, and only after it does the tool call's block open. Because the opening event is blank, it cannot identify an update. Under `display: "updates"`, which requires the `thinking-display-updates-2026-08-18` beta, a client treats the block as an update from the moment one of its deltas contains text. Several seconds of quiet before an update is ordinary.